In late July 2026, a developer at a recipe app keeps months of work in the Claude Console's old prompt-testing page: saved prompts for meal plans, variables for dietary preferences, and a set of evals. She assumes it will all be usable in the newer interface.

That assumption is wrong. On July 17, 2026, Anthropic announced the sunset of the legacy Workbench at platform.claude.com/workbench, with access set to end on August 17, 2026. The updated version, found at platform.claude.com/playground, does not support the legacy tool's saved prompts, variables, or evals. Her way to keep them is an export, which was offered from the banner and under **Organizational Settings**. The updated Workbench was renamed playground on August 18, 2026, and it shows the full SDK request and the API response for each run.